Each entry in `inference.model_id_overrides` pairs a Claude API model ID with the ID that your cloud account uses for that model. A self-hosted Claude Managed Agents server needs the map when the ID it would send differs from the one in your account. For Claude Models on Google Cloud (Google managed), the settings file can look like this:

```yaml
inference:
  provider: vertex
  region: us-east5
  project_id: my-project
  model_id_overrides:
    claude-haiku-4-5: claude-haiku-4-5@20251001
```

The left and right sides must name one and the same model, since the server builds every request for whichever model the agent names.